**Instruction files for a Claude Code subagent in its own worktree**

A worktree-isolated subagent in Claude Code runs in its own git worktree, but the instruction files it starts with come from your main conversation, not from that worktree. A further rule holds when the worktree sits in the default location under `.claude/worktrees/`: as the subagent reads files there, it doesn't load the `CLAUDE.md` file or the `.claude/rules/` directory at the worktree's root. That stays true even when those files differ on the worktree's branch.